Someone reading the `meeting-sdk/windows` skill in the Zoom plugin for Claude needs to know which file is the entrypoint and which is optional. The entrypoint is `SKILL.md`. The preflight checklist for Zoom Meeting SDK work on Windows is recommended as an operational convention, but the skill does not require it. That optional file is the "Meeting SDK Windows 5-Minute Preflight Runbook", stored as `RUNBOOK.md` in Anthropic's `knowledge-work-plugins` repository.